The support bot at a furniture retailer looks up an order, sees a note about a split shipment, and charges ahead to the refund tool without weighing that note. The developer would like Claude to pause after each lookup and plan.

A short system prompt instruction fits this need. It asks for more interleaved thinking, which is the reasoning Claude does between one tool call and the next. Claude often skips that reasoning when the following call seems obvious, so an explicit request helps when it moves too quickly. This wording can go into the system prompt:

```text
After each tool result, reflect on what it shows and plan your next step before you act.
```

The line asks for two things: a look at what the result shows, and a plan made before the next action. Raising effort is the other option for the same symptom.